A CTO at a payments startup, Nadia, reads a status report saying that anonymous API routes "can't happen anymore" because the team wrote the rule down for Claude Code. A week later one such route appears in a branch, and she asks how that was possible.

The team had written a skill, a `SKILL.md` file of instructions that loads for relevant tasks. A skill is a control, but an advisory one. It makes Claude likely to apply the policy while the code is written, and nothing forces a session to comply with it.

For a policy that must always hold, Nadia's team needs something deterministic behind the skill. One option is a Claude Code hook, a check that runs on each matching action, set to block the action. Another is a review pass that re-checks the policy at the pull request. The team keeps the skill and adds that layer behind it.